# Worked example: reading the Spend by project report in Claude

A finance analyst at a Claude Enterprise organization wants last month's spend per cost code. The organization uses project tags (beta), with a tag named `cost_code` whose values are set on each project. She opens Organization settings > Usage > Spend by project, selects `cost_code` in "Group by," narrows the view with "Period" and "Product," and clicks "Export CSV." The data stops at the end of yesterday, UTC.

Several things in the results need interpreting.

*A row called "Not in a project."* This is spend that happened outside any project. Claude Code sessions with no project set end up here.

*A row called "No tag value."* This spend did occur in projects, but those projects had no value for `cost_code`.

*Entries named "Private project."* The page and the CSV hide the names of private projects. The real names remain visible in the Analytics dashboard, the Analytics API, and the Compliance API.

*A busy project with almost no spend.* Usage covered by seats is left out of the report, so a project that runs mostly on seats can show little or nothing.

*A project that is absent.* Only projects with usage in the selected dates are listed.

*A total that differs from the invoice.* Amounts come after the organization's discount and before credits, and recent figures can shift until about a week after the month ends.

If she extends the period further back, she should remember that reporting began when project tags became available to her organization, so earlier dates do not represent the full history.